The results and alerts that a team receives about risky agent behavior come from its own self-hosted Claude Managed Agents server, at the end of an exchange with Claude. Sessions that are new or have changed go to Claude along with the agent's setup, and findings come back. Before reporting, the server pauses any agent with several high-risk sessions, provided automatic pause is enabled. This sequence is a risk detection check.